The methods of `client.Beta.Vaults.Credentials` in the Anthropic Go SDK (beta) each take one positional string ID, but not the same one. `New` and `List` take `vaultID`. `Get`, `Update`, `Delete`, `Archive` and `MCPOAuthValidate` take only `credentialID` followed by a params struct such as `anthropic.BetaVaultCredentialGetParams`. Those five have no positional vault argument, although their URL paths also contain `{vault_id}`.

```go
// GET /v1/vaults/{vault_id}/credentials
client.Beta.Vaults.Credentials.List(ctx context.Context, vaultID string, params anthropic.BetaVaultCredentialListParams) (*pagination.PageCursor[anthropic.BetaManagedAgentsCredential], error)

// GET /v1/vaults/{vault_id}/credentials/{credential_id}
client.Beta.Vaults.Credentials.Get(ctx context.Context, credentialID string, params anthropic.BetaVaultCredentialGetParams) (*anthropic.BetaManagedAgentsCredential, error)
```